**Question:** My task is way easier to show than to write out. Can I just demonstrate it to Claude in Chrome and have it remember?

**Answer:** If you have the classic side panel of Claude in Chrome, you can teach by demonstration. Click the cursor icon in the menu bar, or type `/` in the chat bar and select "Record workflow". Then perform the task yourself, clicking, typing and narrating as you go, while Claude watches your screen and listens to your voice. When you finish, Claude generates a shortcut, which is a saved, repeatable workflow. It has three parts: a name, a prompt describing what you did, and the starting URL. This recording method belongs to the classic side panel.